**Why the PHP SDK and a raw HTTP script return different file data**

After an upgrade, Aisha notices that her PHP document service and an old shell script get differently shaped responses for the same uploaded files. The script sends the `files-api-2025-04-14` header over raw HTTP, and the service calls `$client->beta->files`.

The difference dates from version 0.45.0 of the Anthropic PHP SDK (2026-08-31). Since then, the beta Files and Skills services, `$client->beta->files` and `$client->beta->skills`, no longer send the `files-api-2025-04-14` / `skills-2025-10-02` headers. They return the same shapes as the generally available `$client->files` and `$client->skills`, as `Anthropic\Beta\…` classes.

Raw HTTP requests that still send those dated headers keep receiving the beta shapes, which explains the script's output. Aisha updates the PHP service to read the generally available shapes. The script goes on getting beta shapes for as long as it sends the header.